**Seeing an upload's sensitivity classification**

A file that a member uploads to a chat can have its sensitivity classification reported by three parts of the Compliance API: the Activity Feed, the file metadata endpoint and the chat messages endpoint. For a file uploaded to a project, the Activity Feed shows it. This reporting started on December 9, 2026 as a beta for Claude Enterprise organizations, and the classifications are Microsoft Purview sensitivity labels (MIP labels).